**Claude's role in the Cookbook moderation pipeline**

Claude runs in exactly two places in the pipeline from the Claude Cookbook guide "Content policy enforcement with Claude". One is the compiler, which turns policy clauses into rules. The other is the extractor, which reads a piece of content into typed fields. Claude never decides the verdict; a rules engine does. What Claude contributes is the reading: policy interpreted the way a policy person would, and content examined the way a reviewer would.